An engineering lead at a property management company is planning next quarter's mobile work. His team wants to upgrade the library that embeds video meetings in their tenant app, and one developer would like to build with Expo. The lead needs to know what to verify before he commits to the plan.

The Zoom plugin for Claude covers this in its version drift guidance for the Zoom Meeting SDK React Native wrapper. It advises reconfirming two things: the React Native framework compatibility window and the Expo support status. The wrapper and the native SDKs evolve, so an answer found for an earlier version has to be confirmed again.

In practice, the lead checks that the team's React Native version falls inside the compatibility window, and he confirms the current Expo support status before approving the developer's proposal.